Two similar strings express developer access in a Terraform configuration for the Claude API, and they are spelled differently. With a colon, `workspace:developer` is a scope, written as `oauth_scope = "workspace:developer"` on a federation rule. With an underscore, `workspace_developer` is a workspace role. The role is assigned by the Anthropic Terraform provider's `anthropic_workspace_service_account` resource, which takes `workspace_id`, `service_account_id`, and `workspace_role = "workspace_developer"`.